**When Claude Code uses the wrong entry for your server**

A second entry for your MCP server, whether a plugin, an administrator, or you put it there, takes the place of the connector added from the Connectors Directory in Claude Code. Testing file transfers (an experimental feature for moving files between Claude and your tools) needs the directory connector, so no other entry can stay active. For an entry of your own, give its name to `claude mcp remove` in the terminal. To locate or switch off entries, and to spot a connector shown as hidden because it was replaced, type `/mcp` at the prompt.